**Q: Suspect parts have already left our building. What containment actions does the Claude for Manufacturing NCR skill typically list?**

The `ncr-writeup` skill, which writes nonconformance reports (NCRs) in Anthropic's Claude for Manufacturing plugin, has three customer-side locations, all usually of immediate urgency.

- `installed_at_customer` is not visible in the plant's records at all. The typical action is to ask the customer whether any parts have been installed or shipped on.
- `at_customer` comes from delivered shipment records in the ERP (enterprise resource planning system), not the `inventory` tab. The typical action is to notify and request quarantine of the receipt.
- `in_transit` comes from not-yet-delivered shipment records in the ERP. The typical action is to intercept at the carrier.